The `crm-autopilot` skill, part of Anthropic's Small Business plugin, writes just four properties on a HubSpot contact: `email`, `firstname`, `lastname` and `company`. Its instructions say not to write any other contact property. They single out three fields in particular, namely owner, lifecycle stage and lead source, and say never to overwrite them. The reason given is that these three are user-managed fields.